**In a task I can grant Claude a folder to work in. Why won't it ask me for folder access when I'm in Chat?**

It has no way to ask. In a Chat conversation in Claude Desktop on third-party (3P), the tool for requesting folder access is removed. The block goes deeper than the missing tool: the app refuses folder grants to a Chat conversation even when they're requested through internal interfaces.

If Claude only needs to read the folder, add it to a project in Claude Desktop and start a new conversation inside that project, which gives read-only access. For work in a folder that you grant, start a task or a Code session, since those have access to granted folders and a code-execution environment.